To email its heaviest Claude Enterprise users, an orchestra's administration tool was going to join spending data against a hand-kept staff list.

The contact detail is already in the data. When Usage and Cost Analytics API cost rows are grouped by actor, each row identifies its member by `group.actor.user_id` and `group.actor.email_address`. In the Python SDK, confirm that the actor is present and is a `"user_actor"` before reading those fields:

```python
import anthropic

client = anthropic.Anthropic()

cost_rows = client.beta.organization.analytics.cost.list(
    starting_at="2026-06-01T00:00:00Z",
    actor_types=["user_actor"],
    group_by=["actor"],
    limit=1000,
)

for cost_row in cost_rows:
    actor = cost_row.group.actor
    if actor is not None and actor.type == "user_actor":
        print(actor.user_id, actor.email_address, cost_row.cost.amount)
```

The printed amount is in minor units of the row's `cost.currency`, such as cents. The Admin API key must carry the `read:analytics` scope.